Early adoption in a Claude Enterprise rollout can come from giving a team live work context on its first day, so that members aren't pasting or uploading material into each conversation. The way to supply that context is to let Claude reach a tool the team already works in, such as its wiki or ticket tracker. That access comes through a connector, and turning on the first one for a group ranks as one of the higher-leverage rollout moves.